To find out whether a Claude Code plugin makes Claude produce the right thing, you can pair realistic prompts with pass/fail checks and score the outcome. The checks, called graders, might test the reply with a regex, confirm that a certain tool was called, or have a second model judge the reply against a rubric. A prompt together with at least one grader forms a case, and the shell command that runs a suite of such cases against your plugin is `claude plugin eval`, available from Claude Code v2.1.269.